Setup commands like `nvm use 20` modify the environment, and a Claude Code SessionStart hook can capture all of their changes without listing variables one by one. Take a sorted `export -p` snapshot on each side of the setup and compare the two:

```bash
ENV_BEFORE=$(export -p | sort)
source ~/.nvm/nvm.sh
nvm use 20
if [ -n "$CLAUDE_ENV_FILE" ]; then
  ENV_AFTER=$(export -p | sort)
  comm -13 <(echo "$ENV_BEFORE") <(echo "$ENV_AFTER") >> "$CLAUDE_ENV_FILE"
fi
```

The comparison's output is appended to `CLAUDE_ENV_FILE`, which makes the variables reach the shell commands Claude runs later in the session.